**Our `axt-verify run` job starts in a new container every time. Does anything have to survive between executions?**

Yes, the file that you pass with `--state`. It links one run to the next when you verify the Access Transparency transparency log (in beta).

A run uses it in two ways. It proves that the log is an append-only extension of the checkpoint that the previous run saved, a checkpoint being the signed statement that commits to every log entry so far. It also compares any event that it verified before against what it recorded at that time. When the run finishes, it writes the new checkpoint and its progress to the file, and the next run starts from there. Keep that path on storage that persists across containers.